Double `Esc` (pressing `Esc` twice) in Claude Code does one of two things outside vim mode, depending on the prompt input. If the input holds text, the text is cleared and the draft is saved to history, where `Up` recalls it. If the input is empty, the rewind menu opens, which lets you restore or summarize code and conversation from a previous point. Vim mode works differently: there, the rewind menu opens from NORMAL mode.